**Self-check quiz: effort and thinking length in Claude's adaptive thinking**

Adaptive thinking lets Claude decide per request whether to reason before answering, and effort is the setting that shifts how often and how deeply it does so. Try each item before reading the answer.

**1. Put `xhigh`, `low`, `max`, `high` and `medium` in order.**
From least to most thinking: `low`, `medium`, `high`, `xhigh`, `max`.

**2. Which level suits long exploration?**
`xhigh`, where Claude thinks more readily and more deeply than at `high`. At `high` it thinks on most requests that gain from it and goes deep on complex ones.

**3. How do `low` and `medium` differ?**
At `low` Claude thinks as little as possible and skips thinking where speed matters most. At `medium` it thinks a moderate amount and can skip thinking on routine questions.

**4. What caps thinking at `max`?**
Only the request's `max_tokens`. Claude thinks most readily and deeply at this level, with no other limit on length.

**5. True or false: `max` always yields a thinking block.**
False. No level guarantees one.

**6. Do two prompts at the same effort use similar amounts of thinking?**
Not necessarily, because Claude weighs the complexity of the input and whether reasoning would improve the answer. In one test at the default effort, a capital-city question used 0–6 thinking tokens and a pricing problem with two options used 90–163.

**7. A prompt to Claude Opus 5.6 at `medium` says "reply with the total only", and the total is sometimes wrong. Why?**
When asked for only a number at `low` or `medium` effort, Claude Opus 5.6 occasionally skips steps and miscalculates. Having the model work out the calculation prevents this.